Contacts and contact groups in Xero are addressed by `create-contact`, `create-contact-group` and `add-contact-group-contacts`. Items and quotes have `create-item` and `create-quote`, purchase orders have `create-purchase-order` and `download-purchase-order-pdf`, and attachments have `create-attachment-upload` and `download-attachment`. These tool names belong to Meridian Connector for Xero, whose Claude marketplace listing describes delegating client accounting work to Meridian Starter from Claude or Cowork.